**Q: Given only a session ID, how do I see what's attached to a Claude Managed Agents session and get an item's ID? Go SDK.**

Things mounted on a session, such as a GitHub repository, are called session resources. List them with `client.Beta.Sessions.Resources.List`, passing the session ID positionally and an empty params struct:

```go
listed, err := client.Beta.Sessions.Resources.List(ctx, session.ID, anthropic.BetaSessionResourceListParams{})
if err != nil {
    panic(err)
}
repoResourceID := listed.Data[0].ID
```

The resources come back in the result's `Data` slice, and each one has an `ID`. `listed.Data[0].ID` reads the first entry's ID. That resource ID is what `client.Beta.Sessions.Resources.Update` needs when you rotate a mounted repository's authorization token.